**First `hillclimb` search: what it cost and what it returned**

Anthropic's first run of the Claude API skill's `hillclimb` command on tau2-bench retail, on September 6, 2026, consumed $179 USD in evaluation runs and $228 USD in the search's own tokens. In return, the agent's token cost fell from $0.135 to $0.047 USD per task. Scaled to 10,000 conversations a month, that is about $1,350 USD before and $470 USD after. The monthly figure counts only the agent's tokens, and the measurements used earlier models, moving from Claude Opus 5 to Claude Sonnet 5.